**Per-signal headers variables in Claude Code**

`OTEL_EXPORTER_OTLP_METRICS_HEADERS` supplies authentication headers for the metrics signal of Claude Code's OpenTelemetry export. Claude Code merges a per-signal headers variable like this one with the generic `OTEL_EXPORTER_OTLP_HEADERS` for that signal rather than replacing the generic value.

```bash
export OTEL_EXPORTER_OTLP_METRICS_HEADERS="Authorization=Bearer token"
```

An exception arises with managed settings: when an administrator sets `OTEL_EXPORTER_OTLP_HEADERS` there, Claude Code v2.1.217 or later removes developer-set per-signal headers variables at startup. That removal rule isn't the one for sessions exporting to the Enterprise Admin Console's collector.